**I want my logs to record whether each Claude Messages API call really ran at priority. Is that reported anywhere in the response?**

Look in the response's `usage` object. Next to the token counts it carries a `service_tier` field naming the tier assigned to that request:

```json
{
  "usage": {
    "input_tokens": 410,
    "cache_creation_input_tokens": 0,
    "cache_read_input_tokens": 0,
    "output_tokens": 585,
    "service_tier": "priority"
  }
}
```

Here `"priority"` means the request was assigned Priority Tier. Log this field and not the request's `service_tier` parameter, since the default `"auto"` can fall back to other capacity. Priority Tier is part of the legacy service tiers feature and needs an existing capacity commitment, which Anthropic no longer sells.